**Software that customers tell what they want**

A product that takes a customer's stated wish and acts on it, and that finishes many tasks before anyone requests them, is the direction described by Wain Kellum for Canto, the digital asset management company he leads. He contrasted it with the current product, which thousands of organizations operate themselves to get work done. Speaking with Anthropic in a "Voice of the CEO" interview on Canto's use of Claude, Kellum summarized the effort: "We're rebuilding how we operate and rewriting what we sell at the same time."